**Questions and answers about the Code w/ Claude 2026 workshop on persistent memory**

*Which Code w/ Claude 2026 session has participants give an agent memory that lasts?*
The session titled "Agents that remember" does. Its page on claude.com calls it a workshop.

*What do participants do in "Agents that remember"?*
They wire persistent memory onto a Claude agent. Memory is persistent when it survives the end of a working session, so that what an agent learned is still there afterward.

*What problem motivates the workshop?*
The workshop's description says that an agent loses everything it learned when its session is closed. It presents this loss as something that happens at every close, in the words "Every time you close a session, your agent loses everything it learned."

*How does the title relate to the task?*
An agent that loses what it learned at each close does not remember its earlier sessions. The title names the opposite condition, agents that remember, and persistent memory is what the workshop has participants add to a Claude agent in response to that forgetting.

*Is it a talk or a workshop?*
"Agents that remember" is described as a workshop, and the description addresses attendees as the people doing the work: "you'll wire persistent memory onto a Claude agent."